Budgeting for a 150,000-token prompt on the Claude API depends on which model receives it. For nearly all Claude models, long-context requests are billed at standard pricing. One model charges more for prompts above 100,000 tokens, so a prompt of this size falls in its higher-priced range, and that model is Claude Haiku 5.5.